**Listing user profiles in the Claude API**

The List User Profiles endpoint of the Claude API, `GET /v1/user_profiles`, returns the user profiles that belong to your organization. With no query parameters, the most recently created profiles come first.

```bash
curl https://api.anthropic.com/v1/user_profiles \
    -H 'anthropic-version: 2026-10-21' \
    -H "Authorization: Bearer $ANTHROPIC_API_KEY"
```

The response is an object with two members. `data` is an array of `UserProfile` objects, holding the profiles on this page. `next_page` is either a string cursor that points to the following page or `null`. The endpoint accepts two optional headers, `anthropic-version` and `anthropic-workspace-id`.

An example entry of `data` shows the shape of a profile:

```json
{
  "id": "uprof_011CZkZCu8hGbp5mYRQgUmz9",
  "access_type": "application",
  "created_at": "2026-03-15T10:00:00Z",
  "enforcement_actions": [],
  "enforcement_status": "unrestricted",
  "external_user_details": {
    "account_status": "active",
    "country": "US",
    "email_hash": null,
    "entity_type": "business",
    "name_hash": null,
    "onboarded_at": "2024-11-02T08:15:00Z",
    "reference_id": "user_12345"
  },
  "metadata": {},
  "name": "Example User",
  "programs": {
    "cyber": {"requirements": null, "status": "active", "tiers": {}},
    "efs": null
  },
  "type": "user_profile",
  "updated_at": "2026-03-15T10:00:00Z"
}
```

This profile's `id` starts with `uprof_`, and its `type` is `"user_profile"`. Its other top-level fields are `access_type`, `name`, `metadata`, the timestamps `created_at` and `updated_at`, the pair `enforcement_status` and `enforcement_actions`, and two nested objects. The first, `external_user_details`, has seven fields: `account_status`, `country`, `email_hash`, `entity_type`, `name_hash`, `onboarded_at` and `reference_id`. The second, `programs`, holds `cyber`, which contains `requirements`, `status` and `tiers`, and `efs`, which is `null` in this example.